# The WCAG 2.1 AA criteria in the accessibility-review skill

Anthropic's knowledge-work-plugins repository on GitHub contains a Design plugin, and one of its skills is accessibility-review, defined in `design/skills/accessibility-review/SKILL.md`. The skill audits a design or page against WCAG 2.1 AA, the accessibility standard it measures compliance with. A user runs it as `/accessibility-review $ARGUMENTS`, supplying a Figma URL, a URL or a description.

The skill carries a quick reference of twelve numbered criteria, sorted under four headings: Perceivable, Operable, Understandable and Robust.

**Perceivable** has four entries. Criterion 1.1.1 asks that non-text content have alt text, and 1.3.1 asks that information and structure be conveyed semantically. The other two set contrast thresholds. Under 1.4.3 the contrast ratio must be at least 4.5:1 for normal text and at least 3:1 for large text, while 1.4.11 requires non-text contrast of at least 3:1 for UI components and graphics.

**Operable** also has four. All functionality must be available via keyboard (2.1.1), the focus order must be logical (2.4.3), and the focus indicator must be visible (2.4.7). The skill lists 2.5.5 as a touch target size of at least 44x44 CSS pixels.

**Understandable** has three. Criterion 3.2.1 calls for predictable behavior on focus, with no unexpected changes. Error identification, which means describing the error, is 3.3.1, and labels or instructions for inputs are 3.3.2.

**Robust** has a single entry, 4.1.2, which requires a name, role and value for all UI components.